# Bug report: a custom `wait` tool gets hijacked by the desktop handler

**Environment:** Claude API, Python, computer use toolset `computer_toolset_20260801`, plus a custom tool named `wait` that polls a job queue. The scenario is hypothetical.

**Observed:** Calls meant for the queue tool make the desktop pause instead. Separately, every `zoom` call fails, because the sandbox can't crop images.

**Cause 1:** Routing looks at `name` alone. The toolset's 17 member names are `screenshot`, `zoom`, `left_click`, `right_click`, `middle_click`, `double_click`, `triple_click`, `left_click_drag`, `mouse_move`, `left_mouse_down`, `left_mouse_up`, `cursor_position`, `scroll`, `type`, `key`, `hold_key`, and `wait`. A custom tool in the same request may reuse any of them. What marks a `tool_use` block as a computer action is `"toolset_name": "computer"`.

**Fix 1:** Route on both fields. `HANDLERS` is our own table, and `block` is the parsed JSON of one `tool_use` block.

```python
handler = HANDLERS.get((block.get("toolset_name"), block["name"]))
```

The handler receives `input`, which holds only that member's parameters. There is no `action` field to switch on. Keying on the pair also matters for the future, since a later toolset version can add members.

**Cause 2:** Nobody turned `zoom` off. Every member starts enabled, `zoom` included.

**Fix 2:** An environment that can't produce zoom images should withhold the member through `configs`, the toolset's per-member settings, instead of leaving it on and answering with errors.

```json
{
  "type": "computer_toolset_20260801",
  "configs": { "zoom": { "enabled": false } }
}
```

**Remaining case:** If Claude still calls a member that is withheld or has no implementation, the lookup finds nothing. Answer that block with a `tool_result` that sets `is_error: true`.